Which Claude Platform API shortens the wait for the first fragment of a long tool parameter, such as a block of code? The Messages API does, whichever Claude model the request names. It can skip the server-side buffering and validation of tool input and stream the pieces right away, at the price of possibly partial or invalid JSON. That behavior is called fine-grained tool streaming, and its Messages API status is Available, with all models covered.